The datapack-builder skill, part of the investment-banking plugin in Anthropic's financial-services GitHub repository, builds Excel data packs from CIMs (Confidential Information Memorandums), SEC filings and similar material. Its step-by-step workflow closes with two phases: Phase 5, Quality Control and Validation, and Phase 6, Final Delivery. Phase 5 is split into five groups of checks, covering data accuracy, format consistency, structure and completeness, professional presentation, and documentation and assumptions.